**How safe is Claude in Chrome against malicious websites, honestly?**

Anthropic itself says the protections aren't foolproof. It warns that browser AI such as Claude in Chrome faces unique security risks, notably prompt injection, where instructions hidden on a page try to trick Claude into unintended actions such as sharing your bank information or deleting important files. According to Anthropic, the extension's built-in defenses have been tested against real attacks. The remaining risk has two stated causes: attack vectors constantly evolve, and Claude may hallucinate, leading to actions you did not intend. Anthropic has shared its testing results, including possible attack scenarios, and strongly encourages reading about the risks before using the product.